When a request for a text, a calendar event or a reminder brings up no card or prompt for taking action, rewording it with more specifics can help. "Remind me to call the dentist tomorrow at 2 PM" is the kind of precise request to aim for. Restarting the app and trying again is another remedy, as is updating to the newest version in the App Store. These steps address the case where Claude for iOS isn't offering to use the device's apps.